`/v1/organizations` is the path prefix of the Claude Admin API, and the endpoints for Workload Identity Federation (WIF) sit under it alongside the rest of that API. They create and manage three kinds of resource programmatically: service accounts, federation issuers and federation rules. Scripts can therefore do work that would otherwise mean clicking through the Claude Console. The intended uses are keeping federation configuration in infrastructure as code, provisioning it from CI, and reproducing it across organizations.